**Comparison: consult and help in the FDE App plugin**

FDE App, a Claude marketplace plugin that its listing calls a Forward Deployed Engineer for a company, has six named components alongside its connector: consult, help, map, plan, scope and start. Two of them, consult and help, both draw on the company's library, the saved material that FDE App holds about that company. Their listed purposes differ.

| | consult | help |
|---|---|---|
| Questions it answers | Questions about the company | What FDE App can do, and how to do something with it |
| What it draws on | The company's saved library, with the document cited | What the library holds and the follow-ups due |
| Guidance it gives | Advice on decisions | What to do next for this company |
| Work on changes | Maps, plans and scopes changes | None named in the listing |

The consult component, as the listing describes it, is directed at the company itself. When it answers a question from the saved library, it cites the document that the answer came from. It also advises on decisions, and it maps, plans and scopes changes, three activities that share their names with the separate map, plan and scope components.

The help component is directed partly at the plugin and partly at next steps. The listing says that it explains FDE App's abilities and how to use them, and that it tells the user what to do next for the company, working from the library's contents and from follow-ups that are due. It is meant for moments such as a user asking for help.